**I build one long-running Anthropic SDK client with a short-term key for Claude Platform on AWS. The SDK renews the token in the background, right?**

It doesn't. The Anthropic SDK never refreshes a short-term API key, the time-limited bearer token generated from AWS credentials. Renewal is your code's job and takes two steps: generate a new token, then construct a new client with it. In Python, with the beta `AnthropicAWS` client, that means running both steps again when the token expires:

```python
from token_generator_for_aws_external_anthropic import TokenGenerator
from anthropic import AnthropicAWS

def new_client():
    token = TokenGenerator(region="us-west-2").get_token()
    return AnthropicAWS(api_key=token, aws_region="us-west-2")
```

Since these tokens live 12 hours at most, any process that runs longer has to replace its client this way.